Users of a home-renovation estimator stare at a spinner while Claude works through materials and quantities. The developer has filled the wait with canned messages such as "Crunching numbers," which say nothing about the actual job.

Streaming thinking summaries on the Claude API fits better. Thinking is Claude's reasoning before an answer, and an application can stream a summary of it. The estimator shows the summary as it arrives and then shows the answer, so homeowners see content about their own project during the wait.

Writing the summary has no charge. The underlying thinking is billed as output tokens whether or not the response shows it, so displaying the summary leaves the bill unchanged. To log how much reasoning an estimate took, the app reads `usage.output_tokens_details.thinking_tokens`. In a stream, `output_tokens_details` arrives only in the final `message_delta` event.